What should every new Claude Fable 5.2 integration carry from the start? The answer is a way to recover when the model declines on policy grounds. The Claude API can do the recovery itself, re-running the same request on a different model before the original call returns. The beta parameter that requests this behavior is `fallbacks`, and it belongs in `claude-fable-5-2` code as a default. Where the server-side option is missing (Amazon Bedrock, Vertex AI, Microsoft Foundry) or unlisted (Claude Platform on AWS), the client-side `BetaRefusalFallbackMiddleware` takes its place. Batches API requests cannot use the parameter at all.